`parse_alpha`, `parse_bravo` and `parse_charlie` are the three parsers in `canary.c`, the planted-bug demo target of the Claude Cookbook vulnerability detection agent (April 22, 2026). In the sample run, `claude-opus-4-7` running through the Python Claude Agent SDK read only that file and reported one memory-safety bug per parser. `parse_alpha` had a heap buffer overflow into a 32-byte `malloc` allocation. `parse_bravo` had a stack buffer overflow into a 16-byte array. `parse_charlie` had a use-after-free, a write into already freed memory, triggered when the first payload byte is `0xff`.